**The `[1m]` suffix is unnecessary on newer models**

The `[1m]` suffix selects a model variant with a 1 million token context window in Claude Code, but many models don't need it. Fable models, Sonnet 5 and later, Haiku 5.5, and Opus 4.7 and later already run with the 1M window by default. This holds for sessions on Amazon Bedrock, Google Cloud's Agent Platform, and Microsoft Foundry, as well as Claude apps gateway sessions.